**`.lsp.json` in a Claude Code plugin**

`.lsp.json` sits at the root of a Claude Code plugin and declares LSP servers, which are language servers that give Claude diagnostics and code navigation for a language. This file connects `gopls`, the Go language server:

```json
{
  "gopls": {
    "command": "gopls",
    "args": ["serve"],
    "extensionToLanguage": {
      ".go": "go"
    }
  }
}
```

The entry runs the `gopls` command with the argument `serve`, and its `extensionToLanguage` object maps the `.go` extension to the language `go`, so the server covers `.go` files.